**`disableAllHooks` in the Agent SDK's `managedSettings` option**

`disableAllHooks` can be passed through the Agent SDK's `managedSettings` option, which requires Claude Code v2.1.309 or later. On a machine where an administrator deploys managed settings, Claude Code ignores the key unless that administrator lets an embedding host add policy. Where it does take effect, user, project, local and plugin hooks stop, as do any hooks in the SDK's `settings` option. An administrator's managed hooks, the hooks of force-enabled plugins, and your SDK hook callbacks keep running.